**Is switching thinking off only for the small Haiku models, or do Opus and Sonnet support it too?**

All three families have models that support it on Claude Platform, ten in total:

- **Opus:** `claude-opus-5`, `claude-opus-4-8`, `claude-opus-4-7`, `claude-opus-4-6`, `claude-opus-4-5-20251101`
- **Sonnet:** `claude-sonnet-5-5`, `claude-sonnet-5`, `claude-sonnet-4-6`
- **Haiku:** `claude-haiku-5-5`, `claude-haiku-4-5-20251001`

Some come with conditions. Claude Sonnet 5.5 takes `{"type": "between_tools"}` as its `thinking` value, while Claude Opus 5 and Claude Haiku 5.5 take `{"type": "disabled"}`, and those three need `high` effort or lower. Claude Sonnet 5.6 is absent from the list because it always thinks.